**Q: I came across something called tres-settings-management while browsing Claude Code plugins. What is it, and where does it come from?**

It is one of the skills in the TRES Finance plugin for Claude Code, an official TRES Finance plugin covering blockchain accounting workflows, ledger management and transaction analysis. The plugin's folder is `tres-finance-plugin`, in the GitHub repository anthropics/claude-plugins-community.

The skill lets users view and modify their TRES Finance configuration through the TRES MCP GraphQL API. It handles two kinds of configuration: Organization Settings, which apply to the whole organization, and Platform Settings, which apply to an individual blockchain or exchange platform. Both reading and changing settings are in scope.